Three rewrites into a new homepage, a marketing manager at a fitness equipment company has a draft that lists eight advantages, takes a swipe at a rival and uses terms her customers never say. It feels wrong, and she cannot say why.

The competitive-brief skill in Anthropic's marketing plugin names five positioning pitfalls that work as a checklist here:

- Positioning against a competitor rather than for a customer need
- Claiming too many differentiators (the skill says to pick the 1-2 that matter most)
- Using category jargon the customer does not use
- Positioning on features rather than outcomes
- Changing positioning too frequently, which confuses the market

Her draft hits at least the first three. She can cut the eight advantages to one or two, reword the copy in customer language and build it around a customer need. The last pitfall warns her against replacing the result too soon.